Flagging potential fraud from patterns and anomalies in application data is one of three jobs given to Claude in a risk management product for banks and fintechs. A second is authenticating financial documents so that less time goes to manual review, and a third is summarizing complex financial data and giving nuanced risk assessments for faster decisions. Anthropic's case study, which specifies no model version, labels these fraud detection, document verification, and risk analysis, and places them in Inscribe's AI Risk Agents.